**Q: Suppose the regex I gave Claude Code for masking part of an env var doesn't match. It fails safe and hides the variable, right?**

No, not by default. The behavior is controlled by `onExtractNoMatch` on the `mask` entry in `sandbox.credentials.envVars`, and it has three values for the case where the `extract` pattern finds nothing:

- `"warn"` is the default, and it passes the variable through to sandboxed commands unmasked.
- `"deny"` removes the variable from the environment those commands start with.
- `"error"` halts sandbox setup until you fix the configuration.

To get the fail-safe outcome you expected, set `"onExtractNoMatch": "deny"` or `"error"` explicitly. One restriction applies: an entry that uses `decode`, the field for masking JSON Web Tokens, accepts only `"warn"`.